A veterinary clinic's developer is sketching an assistant that reschedules appointments from chat messages. She is unsure which decisions belong to her code and which belong to the model.

Tool use in the Claude API divides the work as a contract. Her application specifies which operations are available, such as finding open slots and moving a booking, and what shape their inputs and outputs take. Claude determines when to call them and how, based on what the pet owner writes.

The model never runs anything on its own. When a booking needs to move, Claude emits a structured request, the clinic's code performs the operation, and the result flows back into the conversation. For server-executed tools such as `web_search`, Anthropic's servers run the operation instead of the application.